A freelance game developer, Ines, never touches the model picker in Claude Code. Still, she sees an unusually slow turn when she moves between planning a feature and building it, and she saw another after one of her requests was flagged.

Two features change models without a `/model` command. The first is `opusplan`, which can switch between Opus and Sonnet when she toggles plan mode. The second is automatic model fallback, which moves the session to a fallback model after a flagged request.

Both matter for prompt caching, which lets the API reuse conversation content that it already processed. Every model keeps a separate cache, so the request after either switch starts a fresh one. Plan mode alone appends its instructions as conversation messages and keeps the cache; with `opusplan`, the model change is what costs Ines the slower turn.